# The life of a thinking block on Claude Sonnet 5.6

A Messages API response is a list of content blocks, each labeled with a `type`. On Claude Sonnet 5.6, some of those blocks can have the type `thinking`. Four properties govern how an application treats them.

**It usually looks empty.** With default settings, a Claude Sonnet 5.6 `thinking` block carries a signature but no text. Two kinds of content are hidden as a result: the model's reasoning, and the progress updates that it writes between tool calls.

**It costs tokens regardless.** Thinking is billed as output, and it draws on the same `max_tokens` limit as the visible answer (`maxTokens` in Java and PHP, `MaxTokens` in C# and Go). If thinking consumes the whole allowance, the response ends with `stop_reason: "max_tokens"` and contains no text, which is why code should inspect the stop reason on every response.

**It has to travel back.** A tool-use loop sends the conversation to the API again after each tool call. In that loop, every `thinking` block must be returned exactly as it arrived. Blocks with no text are included in this rule, so a cleanup step that strips empty blocks from the history is a mistake on Claude Sonnet 5.6.

**It fixes what came before it.** Once a thinking block is sent back, the API performs a prefix check: it verifies that the system prompt, the tools and all earlier messages are unchanged. A request that fails is answered, by default, with a 400 error stating that the block is "bound to a different conversation". Consider an agent that rewrites the user's first message on its third round trip. That message precedes the returned block, so the request fails the check.